Marcus holds the Admin role in his firm's Claude organization and was told to get Claude running in Slack by Friday. He can't connect the workspace, can't cap spending, and assumes something is broken.

Nothing is. For Claude Tag (Claude working in Slack channels, on Team and Enterprise plans), the built-in Admin role can't pair a Slack workspace, manage access bundles (the packages of connections and repositories Claude Tag uses), open the Activity page or memory files, or set spend limits. Those tasks need an Owner, who sets spend limits on the Usage page.

Enterprise adds one exception: a Claude Tag admin, a member whose custom role has the `Claude Tag Admin` permission, can also manage access bundles. Pairing remains with the Owner on both plans, so Marcus needs an Owner of this Claude organization to pair the workspace and set the limit.